# True or false: sandbox networking in self-hosted Claude Managed Agents

These statements concern the Kubernetes install, where `egress.mode` (`closed`, `gateway`, or `publicInternet`) limits the traffic of the sandbox pods that run an agent's tools.

**1. Nothing can leave a `closed` sandbox.**
False. The mode blocks internet access, yet code carrying its own key or token for your server can store data on that server. Before real work begins, confirm that pings are blocked, keep sandboxes off cluster DNS, and read the mode's other limits in the documentation in your release's archive.

**2. A `publicInternet` sandbox still runs startup checks.**
True. Whatever the mode, a sandbox won't start if it can connect to the cluster's API Service or to cloud metadata services. Only `closed` and `gateway` add internet and DNS addresses.

**3. `gateway` tests the same addresses as `closed`.**
False. The cluster DNS servers listed in the pod's `/etc/resolv.conf` are tried on TCP port 53 only in `closed`.

**4. A running sandbox has been shown to lack cluster DNS.**
False. The startup checks can miss access that a network policy grants. The archive's documentation has DNS checks to run at install time and after every policy change.

**5. A narrower mode stops pings.**
False. Some network plugins, kube-router in k3s among them, let pings bypass network policies in any mode, so sandbox code can put data in a ping to any address. Test between two sandbox pods in which no session has run a command:

```bash
kubectl -n cma exec <first-pod-name> -c worker -- ping -c 2 -W 2 <second-pod-address>
```

Only `100% packet loss` shows a block. A different error proves nothing.

**6. The server's Service is always `cma-server`.**
False. With `earlierNames: true` in the server values file, it is `cma-onprem`. For `closed` mode, use that name when printing the cluster IP and in the `name` value under `egress.closed.hosts`.